A grant-writing tool produces complete multi-page funding proposals through the Claude API, and nonprofit staff see nothing until the draft is finished. Hoping to speed things up, the developer spends a week paring down the style guide in the prompt. The bill drops, yet the proposals arrive about as late as before.

That outcome is expected for this kind of workload. Uncached input tokens add to time to first token, the wait before output starts, so a shorter prompt helps when that opening wait is what users care about. Here users wait for the whole task, and most of that time usually goes to writing output. Shortening the prompt then mostly saves cost. The trimmed style guide may be worth keeping for the savings, but to recover seconds the developer should look at other levers, such as output tokens, and test them on an eval.